TikTok Ads is read through a native connector in the growth-pulse skill of Anthropic's Small Business plugin. The skill calls `advertiser_info_get` first to confirm the account, then `report_integrated_get` at campaign level for the last 7 days and the prior 7, pulling spend, impressions, clicks, results and cost per result. It shares reads and traps with the `ad-manager` skill, whose SKILL.md is to be read before the first call. Google Ads is not wired into growth-pulse; its connector lives on `ad-manager`, so growth-pulse asks for a CSV export.